**Q: I expected a Security scan column in our Claude plugin inventory, but I see Version instead. Why?**

Security scanning is off for your organization. The plugin table on the **Inventory** tab of **Plugins & skills** (or the **Plugins** page) in **Organization settings** shows a **Security scan** column, with the result of each item's scan, only when scanning is on. When it's off, that column is **Version**. To change this in a Claude Team or Enterprise organization, open the **Policy** tab at https://claude.ai/admin-settings/skills?tab=policy and turn on the **Skill and plugin security scanning** switch.